**Hostname or raw IP for a private MCP server in self-hosted Claude Managed Agents? How do you decide?**

Choose the IP address in two cases: the Model Context Protocol (MCP) server is outside `10.0.0.0/8`, `172.16.0.0/12`, and `192.168.0.0/16`, or its DNS records aren't under your control.

To set it up, add the address to `mcp.allowed_hostnames` in the settings file, apply the change, and write the address into the agent's MCP server URL. The MCP server's certificate must include that address.

Review the rest of your allowlist first. Your other allowed MCP servers can redirect requests to the listed address, so list it only if you trust them.